**Worked example: an analytics vendor DPA at a financial institution**

The policy-monitor skill in the privacy-legal plugin (Anthropic's claude-for-legal repository) names one case as a GLBA gap: a data processing agreement (DPA) is signed with an analytics vendor receiving NPI, meaning nonpublic personal information, and the Reg P notice gets no matching update. A sweep would reach that finding in stages.

**Scope.** The sweep starts from the **Last policy sweep** date under `## Outputs` and takes files dated later. If the DPA review is among them, it is read. Had no date been recorded, every file would be scanned as a first sweep, and with no new files the sweep would report no new outputs.

**Extraction.** From a signed or approved DPA review, the skill takes the subprocessors added, data locations agreed to, processing purposes covered and obligations to data subjects that the terms create. It flags new processing categories, new data locations and obligations inconsistent with policy. An unlisted subprocessor is flagged only if the policy names its subprocessors.

**Sectoral comparison.** Because the footprint includes GLBA / Reg P, practice is also compared with the GLBA initial and annual privacy notice (12 C.F.R. Part 1016, or the functional regulator's equivalent). The flags are new NPI categories, sharing with non-affiliated third parties and altered opt-out mechanics that the notice doesn't reflect. The vendor receives NPI and the notice is unchanged, so a gap is recorded.

**If the notice cannot be found.** Claude is instructed to state this explicitly instead of quietly checking the website policy alone, since a fintech DPO (data protection officer) would otherwise ship an outdated regulator-facing notice without warning.

**Close.** On completion, the sweep date in `~/.claude/plugins/config/claude-for-legal/privacy-legal/CLAUDE.md` becomes today's date.